Test count suggestions are weak constraints, the riv2025-long-horizon-coding-agent-demo's CLAUDE.md reports. When the archived demo's coding agent was asked for "~50 tests", it still produced 210+. The document says that if strict control over the number of tests is needed, it may have to be enforced in the harness code rather than in the prompt. As of 2026-02-26, the demo's configured model was `us.anthropic.claude-opus-4-6-v1`.